**Help desk thread: "Our new workspace isn't exporting Claude spans"**

**Priya (analytics team):** We created a workspace in the Claude Console last week. None of its spans reach the observability platform, although older workspaces report normally.

**Platform admin:** The destination, meaning the OTLP endpoint that the Claude API sends OpenTelemetry spans to, has **Workspaces** set to **Selected**. That option covers only the workspaces someone picked. **All** would have included yours, because it covers every workspace, the Default Workspace and later ones too. **All except** behaves like **All** without the picked workspaces.

**Priya:** Can I fix this myself?

**Platform admin:** Yes, since you hold the developer role in the organization and the Workspace Admin role in that workspace. Open `https://platform.claude.com/settings/opentelemetry`, set the **Workspace** filter to your workspace, and use the **More actions** menu in the destination's row to add it. The same menu removes it. On Claude Platform on AWS the Console has no Workspace Admin role and the IAM policy decides, but we aren't on that platform.

**Priya:** And if we want new workspaces included automatically?

**Platform admin:** That edit needs the admin role. With the **Workspace** filter showing **All**, I click the destination, change its **Workspaces** section and click **Save**. For **All except**, I choose the exclusions in the search box under the options.

**Priya:** Added. How do I confirm it?

**Platform admin:** Select your workspace and send a Messages API request in playground. A request from your application or a Managed Agents session there also works. The **Delivery** column should show **Healthy**, which can take about a minute. If it shows **Failing**, hover over it and send me the last error.